**Why a script should read `source_type` before editing group membership in Claude Enterprise**

Ownership decides whether the Admin API may change who is in a group. In a Claude Enterprise (claude.ai) organization, `source_type: "direct"` marks a group created in claude.ai organization settings or through the API, and `source_type: "scim"` marks one provisioned by the identity provider. Membership of a `scim` group is managed in the identity provider, so adding or removing a member through the API returns 400.

One read reveals the owner. `GET /v1/organizations/rbac_groups/{rbac_group_id}` returns the group for a given ID and requires `read:rbac_groups`. This Python SDK example checks before it writes:

```python
import anthropic

client = anthropic.Anthropic()

group = client.beta.organization.rbac_groups.retrieve(
    "rbac_group_01UvWxYzAbCdEfGhIjKlMn"
)

if group.source_type == "scim":
    print(f"{group.name} is managed in the identity provider")
else:
    client.beta.organization.rbac_groups.members.add(
        group.id, user_id="user_01AbCdEfGhIjKlMnOpQrSt"
    )
```

The check also helps with interpreting errors, because the status codes overlap:

| Call | 400 | 404 |
| --- | --- | --- |
| Add a member | The user is already in the group, or the group is `scim` | The user is not a member of any of the enterprise's organizations |
| Remove a member | The group is `scim` | The user is not in the group |

With the `scim` case ruled out, a duplicate add is the remaining cause in the table for a 400 from the add call.

The removal endpoint is `DELETE /v1/organizations/rbac_groups/{rbac_group_id}/members/{user_id}`. Like the add call, it requires `write:rbac_groups`. It takes the person out of the group only, leaving their organization membership in place, and confirms with `type: "rbac_group_member_deleted"`.